Reviewing the summer of 2025, the developer of a language-exchange app noticed that her Claude API account had gained capacity without anyone on the team touching a setting. The app used Claude Sonnet 4 for chat corrections and Claude Opus 4 for essay feedback.

Anthropic had raised rate limits, the caps on how much an account can use the API, in several steps:

- July 17, 2025: higher rate limits for Claude Sonnet 4 on the Claude API.
- July 24, 2025: higher rate limits for Claude Opus 4 on the Claude API.
- August 26, 2025: higher rate limits on the 1M token context window for Claude Sonnet 4 on the Claude API.

For customers with usage tier 1–4 rate limits, the two July increases applied to the account immediately, with no action needed. Her account had such limits, which explains why nothing appeared in the team's change history.